Spare-part prices for an appliance repair shop come from a function on the shop's own server, and the developer wants a quoting agent to use it. Who executes that function, and how does the answer get back?

Claude Managed Agents (beta header `anthropic-beta: managed-agents-2026-04-01`) covers this with a custom tool, and running it is the job of the developer's code. When the agent calls the tool and the call is allowed, the client executes the function and sends the output as a `user.custom_tool_result` event. The event has a `custom_tool_use_id` and a `content` array of blocks:

```bash
curl -X POST https://api.anthropic.com/v1/sessions/$SESSION_ID/events \
  -H "Content-Type: application/json" \
  -H "x-api-key: $ANTHROPIC_API_KEY" \
  -H "anthropic-version: 2026-10-21" \
  -H "anthropic-beta: managed-agents-2026-04-01" \
  -d '{
    "events": [
      {
        "type": "user.custom_tool_result",
        "custom_tool_use_id": "sevt_abc123",
        "content": [{ "type": "text", "text": "Drain pump: in stock, $38." }]
      }
    ]
  }'
```

A call showing `"evaluated_permission": "ask"` is paused and needs a `user.tool_confirmation` first.